**`billing_policy` and its beta header**

`billing_policy` is the part of a Claude API request that holds `bill_to` in Claude Platform linked billing (beta). Any request that sends it needs the `user-profiles-billing-2026-10-01` beta header. Without the header, the Claude API returns a 400 `invalid_request_error` with no error code, and adding the header fixes it. The same 400 appears when `billing_policy` has a missing or invalid field, in which case you correct `billing_policy` itself.